**The "search meeting content, then retrieve assets" workflow**

"Search meeting content, then retrieve assets" is a key workflow in the `zoom-mcp` skill of the partner-built Zoom plugin for Claude. It has three steps on the Zoom MCP server. First comes a `search_meetings` call with a query `q` and a `from`/`to` date range. Next, one of the returned meetings is chosen. Finally, `get_meeting_assets` is called with `meetingId` set to that meeting's ID or UUID.

```text
search_meetings
  q: "Q4 planning discussion"
  from: "2026-03-01"
  to: "2026-03-06"
→ choose a returned meeting
→ get_meeting_assets  meetingId: "MEETING_ID_OR_UUID"
```